One line in a config file picks the model for a beekeeping supplier's advice bot. After someone edited that line, the discount on the bot's repeated 3K-token instructions vanished, even though the request-building code was untouched.

Claude prompt caching, switched on by a `cache_control` marker, applies only when the prompt prefix meets a minimum length set per model. A 3K-token prompt caches on Claude Opus 5, Opus 4.8 and Sonnet 4.6. On Opus 4.6 or Haiku 4.5, whose minimum is 4096 tokens, it silently doesn't, and `cache_creation_input_tokens` stays at 0.

A model change can also work in the other direction. Claude Opus 5 has a 512-token minimum, half of the 1024 on Opus 4.8. The supplier's separate 800-token order-lookup prompt, already marked but too short on Opus 4.8, begins creating cache entries on Claude Opus 5 with no code change.